**Comparing an agent's settings with the security guide**

Before a launch, an operations engineer named Sofia has an agent's configuration open in one window and Anthropic's "Secure your Managed Agents deployment" guide in another. She is ticking items off by eye and worries she will miss one.

Claude Code can make that comparison. The bundled `/claude-api` skill includes the subcommand `managed-agents-secure`, which reads the settings of one Managed Agent and reports where they match the guide and where they differ from it. She types it at the Claude Code prompt, where the square brackets mark the agent ID as optional:

```text
/claude-api managed-agents-secure [<agent-id>]
```

There are two requirements: Claude Code v2.1.304 or later, and the `ant` CLI (command-line tool). The subcommand covers one Managed Agent per run, so Sofia runs it once for each of her three agents.